**Q: What kinds of Agent Skills are people actually building? Is there any way to group them?**

Anthropic reports seeing three major types of Agent Skills so far.

Foundational skills cover core capabilities that everyone needs, such as working with documents, spreadsheets and presentations. They encode best practices for generating and manipulating documents, and examples can be explored in Anthropic's public repository.

Partner skills come from companies that want their services to be accessible to agents. K-Dense, Browserbase and Notion are among the many companies creating skills that integrate their services directly.

Enterprise skills are proprietary ones that organizations build to encode their internal processes and domain expertise. They capture the specific workflows, compliance requirements and institutional knowledge that make an agent useful for enterprise work.